**Q: If I switch clouds later, how likely is it that my model loses programmatic tool calling?**

Only Claude Mythos models are at risk. For programmatic tool calling (Claude calling your tools from code in a code execution container, via the Messages API), the same 15 models are listed on the Claude API, Claude Platform on AWS, Claude Models on Google Cloud (Anthropic managed), and Microsoft Foundry (hosted on Anthropic):

- Fable 5.2, 5.1, 5
- Opus 5.6, 5.5, 5, 4.8, 4.7, 4.6, 4.5
- Sonnet 5.6, 5.5, 5, 4.6
- Haiku 5.5

Mythos coverage is where the lists diverge. The Claude API has Mythos 5.2, 5.1, 5, and Preview; Google Cloud and Foundry have those minus Preview; AWS has none.